# Decision record: "your own CA" for a Claude Enterprise MCP tunnel on one Linux host

## Context

We are installing an MCP tunnel for Claude Enterprise. The software to deploy, called the tunnel stack, can go out through Helm, Argo CD, `kubectl apply` or Kustomize, or through Docker Compose on a Linux host. We have a single Linux host and will use Docker Compose. The host can't be given access to `api.anthropic.com`.

## Decision

We will bring our own certificate authority (CA) and leave the server certificate for the stack's proxy to the stack's setup component.

## Reasons

- **Network.** With our own certificates, an Owner (Owner or Primary Owner) adds the CA in claude.ai. The stack therefore needs no access to `api.anthropic.com` and no setup token.
- **Workload.** Under "your own CA", the setup component issues the server certificate and renews it, just as it would with a setup token.
- **Availability.** Own certificates are available on the same terms as MCP tunnels themselves, so there is no separate availability to confirm.

## Alternatives rejected

- **Setup token.** Lacking access to `api.anthropic.com` is one of the cases that call for your own certificates instead.
- **Your own server certificate.** This would also work without that access, but issuing, checking and renewing the server certificate would all become our tasks.

## Consequences

1. The deployment still requires a connect token.
2. We must replace the CA in time for its expiry. This duty isn't a cost of our choice, since it applies under each of the three certificate options, the setup token included.